A pin, in Claude Code's managed `allowedProviders` setting, is the value of an endpoint variable written into a managed `env` block. `allowedProviders` (v2.1.285 or later) lists the services through which a machine may reach Claude. Pins cover the case where a session sends a provider's traffic somewhere other than that provider's own service. Claude Code compares the value the session uses with the pinned value and admits the session only when the two are the same.